To find out how many input tokens a message amounts to for a model such as `claude-opus-5-6`, a Java program can ask the Claude API to count them. The model and user message go into a dedicated params class, `com.anthropic.models.messages.MessageCountTokensParams`. The Claude Java SDK sends it through `client.messages().countTokens(...)`, and `.inputTokens()` reads the count.

```java
MessageCountTokensParams countParams = MessageCountTokensParams.builder()
    .model("claude-opus-5-6")
    .addUserMessage("Hello")
    .build();

long tokens = client.messages().countTokens(countParams).inputTokens();
```